**The `frontmatter` object must mirror `SKILL.md`**

`frontmatter`, in a skill entry that an MCP server returns to Claude, needs the same fields and values as the frontmatter in the skill's `SKILL.md` file. Claude ignores some fields, such as `allowed-tools`, `hooks`, and `model`, but they stay in the entry anyway. A file with these two fields:

```yaml
name: pdf
description: Fill PDF forms
```

has this object in its entry:

```json
"frontmatter": { "name": "pdf", "description": "Fill PDF forms" }
```